**Finished, or only waiting?**

An operations engineer named Hana gets a "done" message on her phone whenever Claude Code stops responding. Several times she returned to her desk and found the session merely paused, with a build still running that would wake it up again.

Her message comes from a `Stop` hook, which runs when the main agent finishes responding. Two arrays in the hook's JSON input separate "session is done" from "session is paused waiting for background work to wake it back up". The `background_tasks` array lists in-flight tasks, and `session_crons` lists scheduled wakeups. Both are present when the task registry is reachable, and both are empty when nothing is in flight or scheduled.

```bash
#!/bin/bash
INPUT=$(cat)
STATE=$(echo "$INPUT" | jq -r 'if .background_tasks == [] and .session_crons == [] then "done" else "not done" end')
```

Comparing against `[]` keeps a missing array from being mistaken for an empty one.